# Support thread: "Our schedule stopped and there's no failed run"

**Developer:** We run a scheduled deployment in Claude Managed Agents (beta) that starts an inventory agent session every morning. It has stopped, and this Python loop shows no error for the day it went quiet:

```python
for run in client.beta.deployment_runs.list(
    deployment_id=deployment.id,
    has_error=True,
):
    print(run.created_at, run.error.type, run.error.message)
```

**Reply:** Check whether someone archived or deleted the deployment's agent. Both actions end with the deployment archived, and neither writes a deployment run. Archiving the agent archives the deployment within the same operation. Deleting the agent takes effect later: the next scheduled trigger finds the agent missing and archives the deployment then.

**Developer:** A colleague did delete an agent. They also archived an environment last month, and that time we saw an error. Why the difference?

**Reply:** An archived environment, like an archived vault, is an unrecoverable session-creation error. The trigger records a failed run (for an environment, `environment_archived_error`) and pauses the deployment. That case leaves a record and a paused deployment. A missing agent leaves no run and an archived deployment.

**Developer:** Can we unpause this one?

**Reply:** No. Unpausing reverses a pause, such as one made with `client.beta.deployments.pause(deployment.id)`. Archiving is terminal: the schedule has ended and the deployment can't be modified, the same state that `client.beta.deployments.archive(deployment.id)` produces.

**Developer:** How do we hear about it sooner next time? We only watch failed runs.

**Reply:** Use webhooks. Each lifecycle change of a deployment (paused, unpaused or archived) emits a webhook event, listed under Deployment events, so your application can react without polling.